To see how many expectations outputs A and B each met in a skill-creator blind comparison, read `passed`, `total`, `pass_rate` and the `details` list (items with `text` and `passed`), which sit under `expectation_results`. To see each output's `score`, `strengths` and `weaknesses`, read `output_quality`. Both keys belong to `comparison.json`, the blind comparator's output in the skill-creator skill from the anthropics/claude-plugins-official repository. Output B's `expectation_results` entry in the schema example is:

```json
"B": {
  "passed": 3,
  "total": 5,
  "pass_rate": 0.60,
  "details": [
    {"text": "Output includes name", "passed": true}
  ]
}
```